**Q: I assumed AIG's CEO pitched the Anthropic deal as a way to cut costs. Is that how he framed it?**

His statement in Anthropic's guide "Claude for the financial industry" is framed around growth. Peter Zaffino, CEO of AIG, said the partnership with Anthropic would "fundamentally transform how we approach underwriting at scale." He went on: "This collaboration is about propelling growth and providing our underwriters the tools to make better decisions at an accelerated pace, ultimately driving our ability to serve more clients with greater insight." The goals Zaffino named were therefore growth, better and faster decisions by AIG's underwriters, and serving more clients with greater insight.